Noor limited the QA group to a short list of models, and the limit holds when testers run Claude Code locally. One tester's cloud session, however, isn't held to that list.

This follows from how group configurations in Claude Code server-managed settings work (Enterprise plans, not yet with HIPAA enabled). A group's model limits hold in local Claude Code sessions. Cloud sessions take the `availableModels` list from elsewhere:

* With a catch-all, the **Everyone else** configuration, they are held to its `availableModels` list.
* Without a catch-all, the list comes from the organization-wide configuration, even in group-based mode.
* If the catch-all omits `availableModels`, members aren't limited by that list in cloud sessions.

Noor's catch-all has no such list. As an Owner, she adds `availableModels` to it at **Organization settings > Claude Code > Managed settings** on claude.ai.